Every morning Alice, a data analyst, types the same login name into a form that an MCP server raises inside Claude Code. She keeps the name on her clipboard to save keystrokes and would rather not see the form at all.

An Elicitation hook can fill it in. Claude Code runs this hook when an MCP server asks for user input mid-task. To answer for the user, the hook exits 0 and prints `"action": "accept"` with the form field values in `content`. The keys in `content` are the property names from the request's `requested_schema`, the schema describing the form's fields. For a form whose schema has a `username` property:

```json
{
  "hookSpecificOutput": {
    "hookEventName": "Elicitation",
    "action": "accept",
    "content": {
      "username": "alice"
    }
  }
}
```

The server receives `accept` along with that `content`, and the dialog is skipped.